**Three shapes of `grade`**

`grade` accepts a bool, a number, or a dict of `{metric_id: number}`. It is the score key on each `results.jsonl` row written during `/claude-api hillclimb`, the workflow that improves a Claude-powered app against a fixed eval. Metrics of the `judge` kind can also have their reasoning stored in `explanation`, an optional sibling dict keyed by metric id.

```json
"grade": {"pass": 1, "quality": 7.2, "verbosity": 3.0},
"explanation": {"quality": "Cites two sources; balanced."}
```